The `MCPServers` declaration on a Claude Managed Agents agent (Go SDK, `client.Beta.Agents.New`) identifies MCP servers but does not authenticate to them. An entry states a name and a URL, and credentials are left out of it:

```go
// no auth here - auth goes in a vault
MCPServers: []anthropic.BetaManagedAgentsURLMCPServerParams{{
    Name: "github",
    URL:  "https://api.githubcopilot.com/mcp/",
}},
```

Authentication material for the server is stored in a vault, a separate object that contains credentials and that a session attaches when it is created.